`assetBalance` is the TRES Finance query that the tres-cost-basis skill uses to view cost basis results per asset-wallet pair. The skill, part of the TRES Finance plugin for Claude Code, marks it as important not to use `organizationBalance` for this. `assetBalance` returns per-wallet asset rows, and each row has a nested `costBasis` field from `FifoCostBasisQuery`.

```graphql
assetBalance(limit: $limit, offset: $offset) {
  totalCount
  results {
    asset { symbol name }
    belongsTo { name }
    costBasis { costBasis totalRealizedGains }
  }
}
```